Lucas helped set up his agency's Claude for Government tenant as a tenant admin and was never placed in an organization. When the project ended, a colleague removed his admin role. The next morning he could not get a login link by email, which was how he had always signed in.

Release 2026.09.15.1 made this the expected result. It changed what removing a tenant admin does for someone who is not yet in an organization. Such a person can no longer request an emailed sign-in link, and is placed by the sign-in routing rules at their next single sign-on, like any other member.

Lucas should sign in through single sign-on. The tenant's routing rules then decide where he is placed, so the remaining admins can review those rules before removing someone in his position.